**`docker compose run --rm -T setup renew-cert`**

This command runs the `setup` service to renew an MCP tunnel's server certificate by hand in Claude Enterprise, with the flags `--output=dir:/data` and `--renew-before=720h`:

```bash
docker compose run --rm -T setup renew-cert --output=dir:/data --renew-before=720h
```

Run it from the deployment directory of the first Docker Compose host. It applies only where the setup component issues the certificate. An added host, which copies its certificate from the first host, must not run it.